Work on cloud commitments through Claude extends past plans to the commitments themselves, the purchasable SKU catalog, exchanges and costs. Catalog tools are `catalog_sku_attributes`, `catalog_sku_details` and `catalog_sku_offer_comparison`. Commitment tools are `commitments`, `commitments_metrics`, `commitments_summary`, `commitment_attributes`, `commitment_comparison`, `commitment_details` and `commitment_types`. Two further tools are `apply_exchange_recommendations` and `cost_explorer`. Each of these names appears in the tool list of the Archera connector, alongside its commitment plan tools.